The thinking summary, a readable account of Claude's reasoning requested with `"display": "summarized"`, can be shown in a stream on the Claude Messages API. Its timing matters for interface design. With Claude Opus 5.6 and Claude Sonnet 5.6, the streamed summary arrives after the reasoning ends, so it cannot fill the wait on those two models. A different feature, thinking titles, supplies a short status line during the period when Claude is still thinking.